**New to this. What has to be on my CI machine before I run Claude Code's example end-to-end test for a self-hosted environment?**

The example script runs on the same machine as the test runner, so prepare that one host with:

- A git checkout of the repository the session should work in. Run the script from there.
- A runner with the capture Stop hook (the hook that writes each turn's final reply to disk) installed and `E2E_REPLY_DIR` exported to the runner process. Install the hook before starting the runner, and only on test runners.
- A claude.ai sign-in through `claude auth login`. API keys aren't accepted.
- `jq`.

You also set `CLAUDE_TEST_ENVIRONMENT_ID` to the test environment's ID. The script's dispatch flags require Claude Code v2.1.224 or later. Self-hosted environments are in public beta on Team and Enterprise plans.